Stage-race organizers use an app that maintains a cycling route guide. Some days a feed zone changes its name; other days a detour needs a whole new line after kilometer 40. The developer had written edit handling for the first case only.

Claude's text editor tool (`str_replace_based_edit_tool`, type `text_editor_20250728`) covers both. After examining a file or directory, a supported model such as `claude-opus-5-6` might request a change. For existing text that should be swapped for new text, the command is `str_replace`. For text added at a specific line number, it is `insert`. The renamed feed zone produces a `tool_use` block with input like this:

```json
{
  "command": "str_replace",
  "path": "stage_3.txt",
  "old_str": "Feed zone: Mill Road",
  "new_str": "Feed zone: Quarry Lane"
}
```

The detour line suits `insert`. Since the app executes the commands itself, its handler needs a branch for each one.